The VS Code panel, the Desktop app, and cloud sessions are all places where Claude Code's experimental Code Mode is unsupported. To have Claude write JavaScript that makes several tool calls in one step, which is what Code Mode does, a user opens a terminal and starts `claude` interactively. The installation must be the native build. Windows users need one more piece of software installed, Git for Windows.